A firm that negotiates from a playbook and a set of standard positions needs drafted language to agree with them. Checking that agreement is the user's job when the text comes from Claude: hold each output against the playbook and the standard positions and confirm that they match. This verification step is one of Anthropic's guidelines for safe and effective use of Claude for Word, the add-in that Pro, Max, Team, and Enterprise plans can run inside Microsoft Word.